To clear the noise out of a test suite, a Claude marketplace plugin offers an audit that assigns every existing test a verdict and explains why. The possible verdicts are keep, merge, rewrite and delete, and the scope may be a whole suite, a single file or a diff. The listing names this component `test-audit`, part of the Scapegoat plugin.